Do you have to shut down an Anthropic Python SDK client after the last request? Doing so is optional, since the library by default closes its underlying HTTP connections once the client is garbage collected. If you would like to pick the moment, there are two options. A `with Anthropic() as client:` block closes the HTTP client on exit, and the `.close()` method does it manually wherever you call it.

```python
from anthropic import Anthropic

client = Anthropic()

message = client.messages.create(
    model="claude-opus-5-6",
    max_tokens=1024,
    messages=[{"role": "user", "content": "Hello"}],
)

client.close()
```